The operations head at a small firm that arranges home loans, and also orders valuations, wonders whether one data connection to Claude could serve both kinds of work. Cotality's MCP server, listed in the Claude marketplace, is described as covering both. According to Cotality's listing, the server gives access to property data and analytics across real estate, mortgage, insurance, lending and appraisal, along with other workflows that it does not name.

Mortgage and lending match the firm's loan work, and appraisal matches its valuation work, so both sit within the scope Cotality claims. The listing adds that "Available intelligence continues to expand," which means that, by Cotality's account, what the server offers is still growing and is not a fixed set.